To record how a Claude Code slash command is called and what it depends on, an author can write an HTML comment under the frontmatter of the command's Markdown file:

```markdown
<!--
Usage: /deploy [staging|production] [version]
Requires: AWS credentials configured
Example: /deploy staging v1.2.3
-->
```

Such a comment shows usage and lists a dependency in one place. Explaining complicated logic in comments and noting breaking changes between versions round out the practice. All four recommendations, along with this deploy example, appear in the command-development skill of the plugin-dev plugin in anthropics/claude-plugins-official.